Before running a unit conversion, a lab-notebook assistant on Opus 5.5 cleans up the model's tool arguments: numeric strings become numbers and stray spaces are stripped from replies. The cleaned version overwrites the transcript, and later requests lose their reasoning.

Opus 5.5 has preserved thinking, so the Claude API recomputes the record behind each `thinking` block from what the client sends and requires a match. The application should persist the `messages` array exactly as sent and the assistant content exactly as received. That includes `tool_use.input` as the API produced it and text blocks untrimmed.

Cleanup is still allowed for execution. Keep a normalized copy of `tool_use.input` to run the conversion, and echo the original back in the history. A mismatch drops the reasoning after the changed turn (`drop_block`) or fails the request (`error`).